**Finance wants to know what switching from the 5-minute to the 1-hour Claude prompt cache does to our rates. What changes?**

The write price changes. On the Claude API, writing to the 5-minute cache costs 25 percent more than base input tokens, while writing to the 1-hour cache costs 2x base input tokens.

Cache reads are charged at a fraction of the base input price. The multiplier differs by model, so use the figure for the model you call rather than one number for all of them. Content that isn't cached is billed as regular input.

The breakpoints themselves, meaning the `cache_control` markers, are free. Using one or four makes no difference to pricing; only the amount of content cached and read matters.